Marguerite's team reaches Claude through AWS. She copied a teammate's script for renaming a stored secret and noticed that it points at `https://api.anthropic.com`, which is the Claude API address and not the one for her platform.

On Claude Platform on AWS, the Update a Credential endpoint, which edits a credential held in a vault, lives on a different host. The AWS region is part of the host name:

```
https://aws-external-anthropic.$AWS_REGION.api.aws/v1/vaults/$VAULT_ID/credentials/$CREDENTIAL_ID
```

The path after the host, `/v1/vaults/{vault_id}/credentials/{credential_id}`, matches the Claude API, and the method is still POST. Marguerite sets `AWS_REGION` and swaps the host. The endpoint is in beta, so the header `anthropic-beta: managed-agents-2026-04-01` stays. The copied script needs two more edits for AWS: SigV4 signing in place of the Bearer API key, and an `anthropic-workspace-id` header naming the workspace.